**Fast mode for Claude Opus 5 on the Claude API**

Fast mode, an alternative to running a Claude model at standard speed, became available for Claude Opus 5 on the Claude API. Anthropic released it as a research preview and announced it in the claude.com changelog. The price for Claude Opus 5 in fast mode is $10 per million input tokens and $50 per million output tokens, so each output token costs five times as much as each input token.